Resizing the video container to 1280×720 or larger is one fix for a Zoom web SDK app that isn't reaching HD. Adding the Cross-Origin-Opener-Policy (COOP) and Cross-Origin-Embedder-Policy (COEP) headers that SharedArrayBuffer needs is the other. The two remedies address an undersized container and missing headers respectively. The partner-built Zoom plugin for Claude lists both in its HD video resolution guide against the same symptom, video stuck at 360p.